`managed-agents-cma-agent-security-review` is the Claude Cookbook security review recipe for Claude Managed Agents (beta). It supplies a review prompt, setup steps, and working code for an offline reviewer. That reviewer is an optional job you run yourself, separate from the sessions it reviews. It reads each session's events after they are written, with Claude as the reader, because long sessions have too many events for a person.